A question like "we want to start doing X, does our policy cover it?" can still be answered for a team that has no folder of saved privacy impact assessments, DPA (data processing agreement) reviews or triage results. What such a team lacks is the crawl sweep, which stays empty of material until outputs are saved somewhere. This fallback, called direct-query mode, belongs to `/policy-monitor` in the privacy-legal plugin of Anthropic's claude-for-legal repository.